**`api_error`: check a header before resending**

`api_error` with status 500 is the Claude API's report of an unexpected error inside Anthropic's systems. Look at the response's `x-should-retry` header before trying again, and don't retry when its value is `false`. If the failure persists, contact support and supply the request ID, which the error body carries in its `request_id` field. A 500 typed `timeout_error` is a timeout and is a separate case.